The metadata server at `metadata.google.internal` returns a Google-signed identity token on demand to a Google Cloud workload with an attached service account. For Workload Identity Federation (WIF) to the Claude API, the workload sends this request from inside its environment, including the `Metadata-Flavor: Google` header:

```text
GET http://metadata.google.internal/computeMetadata/v1/instance/service-accounts/default/identity?audience=https://api.anthropic.com&format=full
Metadata-Flavor: Google
```

The returned token is then exchanged with Anthropic for a short-lived Claude API access token.